**`docker compose up -d` and the three steps before it**

`docker compose up -d` starts the stack as the last step of a programmatic-access install of MCP tunnels on Claude Platform (research preview). After the setup component, which provisions the tunnel, has finished, three things come before it. Export `TUNNEL_DOMAIN`, write `config/mcp-proxy.yaml`, then export `TUNNEL_TOKEN`. The domain goes first because the proxy config is written with `${TUNNEL_DOMAIN}` substituted in.

```bash
export TUNNEL_DOMAIN=$(sudo cat data/tunnel-domain)
# write config/mcp-proxy.yaml here
export TUNNEL_TOKEN=$(sudo cat data/tunnel-token)
docker compose up -d
```